Priya tunes the prompt behind a recipe-substitution assistant using Claude's hillclimb workflow, which tries prompt variants round by round and scores each against an eval set. She wants a chart of scores that the generated `report.html` does not show. Her first idea is to edit that report directly and add a separate stylesheet.

The hillclimb conventions default to a separate page. `report.html` belongs to the report builder and stays the deliverable. The chart goes in one static, self-contained `.html` file under its own name, never `report.html`. It is stored in the flow directory, the run's folder laid out as `.claude/hillclimb/<flow>/`, and the script that builds it sits beside it. Priya might call the pair `score-chart.html` and `build-score-chart.mjs`. Her page contains only the chart she needs and links to `report.html` for everything else.